`human_review_exemption_not_approved` is one member of a group of three approval error codes in Enterprise Frontier Safeguards (EFS) on Claude Platform; the other two are `storage_not_approved` and `access_transparency_not_approved`. Anthropic puts one of them in `error.details.error_code` when it refuses a request with a 400 error in a workspace that has EFS on. `access_transparency_not_approved` can also come from the platform's workspace without EFS, where the guidance for customers without EFS applies.